A clinic-scheduling startup asks Claude Sonnet 5 for an appointment screen and supplies little design direction. The result looks stylish but wrong for a healthcare tool. The designer replies "don't use that color", and later "make it clean and minimal". The palette changes, yet the new one keeps returning just as the first did.

On open-ended frontend and design briefs, Claude Sonnet 5 might settle into one consistent default look. That house style can work for some briefs and sit badly with healthcare, fintech, enterprise apps, dev tools or dashboards. Vague corrections tend to swap one fixed palette for another without producing variety. Two methods are reliable. The designer can write a concrete alternative spec, which the model follows precisely, or can have Claude Sonnet 5 propose several visual directions first and build only the chosen one.